# Review comments on three agent definitions before a self-hosted Claude Managed Agents upgrade

A support team runs a coordinator agent with subagents on self-hosted Claude Managed Agents 0.16.0 and is moving to 0.20.0. The reviewer received this inventory:

| Agent | Role | Detail |
| --- | --- | --- |
| Triage | Coordinator | Writes a shared skill's version as `latest` |
| Billing | Subagent | Pins the same skill to its newest version number and has a custom tool named `ant__refund` |
| Drafting | Subagent | Uses fast mode with Claude Opus 4.8 |

**Billing, tool name.** Releases after 0.17.0 stopped accepting custom tool names that begin with `ant__`, and an agent that has one can't start sessions. Create a new agent version with the tool renamed, for example to `refund`, and point the coordinator and the clients to it. Clients must handle both `ant__refund` and `refund` until the existing sessions end.

**Triage and Billing, skill version.** These values might look equivalent, but releases after 0.17.0 began treating them as a mismatch: `latest` differs from the newest number. A session doesn't start when a coordinator and its subagents write one skill's version differently. Choose one value for all of them, then point Triage to the updated subagents.

**Drafting, fast mode.** In an upgrade from 0.16.0 or earlier, an agent that uses fast mode with Claude Opus 4.8 must be updated to meet the fast mode requirements. The same holds for any model on Amazon Bedrock, Microsoft Foundry, or a `bedrock-invoke` model gateway. If Drafting is left alone, it runs at standard speed and reports no error. The team also can't save such an agent or override a session's model with fast mode.